Two product managers pull a user count from the same warehouse and get different numbers, because each means something different by "active." Their analytics lead wants everyone's questions answered from the same definitions.

Cyera addresses this with shared context on how to interpret its data, such as what the company means by monthly active users or ARR. Steve Klementowski, Cyera's VP of AI, explained in a Q&A on claude.com that this context is served as a Claude skill included in every team plugin. Before anyone queries Snowflake, the skill fires and loads the context, so the definitions are in place ahead of the query.

Klementowski qualified the result. "We haven't quite cracked context management in Cowork yet, but it seems to be working pretty well," he said, referring to Claude Cowork, the tool that Cyera's employees outside R&D use.